**Team agents and team supervisors in the Zoom Contact Center API**

The `agents` and `supervisors` paths under a team share one pattern in the Zoom Contact Center API. On either path, GET lists the people in that role on the team, POST assigns them and DELETE unassigns them. All three methods use the same path, which contains only the `teamId`. The six operation IDs are:

```
GET    /contact_center/teams/{teamId}/agents       listTeamAgents
POST   /contact_center/teams/{teamId}/agents       assignTeamAgents
DELETE /contact_center/teams/{teamId}/agents       unassignTeamAgents
GET    /contact_center/teams/{teamId}/supervisors  listTeamSupervisors
POST   /contact_center/teams/{teamId}/supervisors  assignTeamSupervisors
DELETE /contact_center/teams/{teamId}/supervisors  unassignTeamSupervisors
```